**Q: So say I'm getting my content plan together, everything's going fine, and then PayPal starts refusing requests for being too frequent. What is Claude supposed to do then?**

Anthropic's content-strategy skill, in the Small Business plugin, has a set procedure for this. Claude fetches PayPal merchant transactions via `list_transactions`. On hitting a rate limit, which is PayPal capping how many requests it accepts, Claude pauses 30 seconds and retries once. If PayPal still blocks the request, Claude offers you a choice: "PayPal is rate-limited. Would you like to switch to QuickBooks or Square instead, or I can continue with historical data I already pulled?" You decide whether to change data sources or proceed with what has already been retrieved.